**Q: Does Claude in Slack only do one-off answers, or can it handle recurring work without me asking every time?**

It can handle ongoing work. Claude Tag, which adds Claude to your team's Slack workspace as a member, goes beyond a single request in two ways that fit this need. Claude can run routines on a schedule, which suits work tied to time. It can also hold a standing responsibility and act on it when something happens in the channel, which suits work triggered by an event. Choose by asking what should start the job: the clock points to a routine, and activity in the channel points to a standing responsibility.